**Once something is published with Spacefast through Claude, can I still change it by chatting, and can I go back if I break it?**

Yes to both. The Spacefast plugin for Claude lets you keep improving published work through chat. You can change the content or the design, and you can share a preview. You can also choose who is able to open the work and connect your own domain to it. If an edit goes wrong, restoring an earlier version is one of the listed options. So publishing is not the final step: content, design, previews, access, the domain and version restores can all be handled from the conversation.